**I'm fairly new to Python projects. What do I type to get my machine ready for working on the Computer Use Demo code?**

Development setup for the Computer Use Demo in anthropics/claude-quickstarts takes three steps. First, create a Python virtual environment and activate it, using the activation line that matches your operating system:

```bash
python -m venv .venv
source .venv/bin/activate  # On Unix
# or
.venv\Scripts\activate  # On Windows
```

Second, install the development dependencies:

```bash
pip install -r dev-requirements.txt
```

Third, install the pre-commit hooks, which run automated checks before commits:

```bash
pre-commit install
```

Only the activation command differs between Unix and Windows in these instructions.